**Q: I set up Claude Code on github.com repos with `/install-github-app`, so I figure the same command works for our GitHub Enterprise Server. Right?**

It doesn't, because `/install-github-app` is for github.com only. On GitHub Enterprise Server (GHES), follow the admin setup flow on claude.ai instead. An Owner or Primary Owner of your Claude organization who can create GitHub Apps on the GHES instance connects it once, from the GitHub Enterprise section of **Organization settings > Git providers**.

GitHub Actions is supported on GHES, but the workflow setup is manual. If you want Actions workflows as well, take the example workflow `examples/claude.yml` from the `anthropics/claude-code-action` repository (https://github.com/anthropics/claude-code-action/blob/main/examples/claude.yml) and adapt it yourself. Claude Code's GHES support is available for Team and Enterprise plans.